**We want people to land in the right Claude Enterprise groups the moment they accept their invitation. Do I have to poll until they join and add them then?**

No polling is needed. Pass `rbac_group_ids` when you create the invite through the Admin API, and the groups are assigned on acceptance. Calling the add-group-member endpoint earlier fails with 404, since it only accepts existing members. In the Python SDK:

```python
client = anthropic.Anthropic()

invite = client.organization.invites.create(
    email="newhire@example.com",
    role="user",
    rbac_group_ids=["rbac_group_01UvWxYzAbCdEfGhIjKlMn"],
)
```

The key needs `write:members`, and a non-empty `rbac_group_ids` also requires `write:rbac_groups`. Organizations whose identity provider provisions users automatically (JIT or SCIM) cannot create invites through the API.